**Tracing exercise: where does each failure land in a Python Claude API handler?**

Read this handler for the Anthropic Python SDK, then follow five failures through it from top to bottom.

```python
try:
    msg = client.messages.create(...)
except anthropic.NotFoundError as e:
    ...
except anthropic.RateLimitError as e:
    ...
except anthropic.APIStatusError as e:
    print(e.status_code, e.message)
except anthropic.APIConnectionError as e:
    ...
```

1. *A mistyped model ID.* The Claude API answers 404, and the first clause takes it.
2. *Too many requests.* The status is 429, so the second clause runs; this is the place to back off and retry. A 429 from a monthly spend cap is not retryable.
3. *A 400 for a missing `max_tokens`.* The SDK raises `anthropic.BadRequestError`. It has no clause here, so `APIStatusError`, which covers any other non-2xx response, prints its status and message.
4. *A 500.* `anthropic.InternalServerError` also falls through to `APIStatusError`.
5. *The network fails before a response arrives.* The last clause, `APIConnectionError`, handles it.

Cases 3 and 4 share a clause although a 500 is retryable and a 400 is not. A program that retries server errors should add `except anthropic.InternalServerError` above the `APIStatusError` line, because each category handled differently needs a separate clause.

The ordering rule at work is most specific subclass first, base class last. It applies in Python, TypeScript, Ruby, Java, C# and PHP; the Go and Rust SDKs do not follow this chain shape.

The per-status class names carry over to TypeScript and Ruby with a different prefix: `anthropic.NotFoundError` becomes `Anthropic.NotFoundError` in TypeScript and `Anthropic::Errors::NotFoundError` in Ruby.